**Turning on prompt caching without placing breakpoints**

A developer who wants the Claude API to stop reprocessing a repeated prompt, but doesn't want to decide where the cached portion ends, can leave that choice to the API. One `cache_control` at the top level of the request is enough to have the cache breakpoint (the point where the cached prefix ends) positioned without manual work. This option is called automatic caching, and it is the easiest entry into prompt caching; explicit breakpoints are the alternative for manual placement.